**Version history of the `--restricted` flag in Claude Code**

`--restricted` starts a Claude Code session in restricted mode, and it exists only in v2.1.248 and later. Releases before v2.1.248 had no such flag. Passing it to one of them produces an unknown-option error, because the flag itself is rejected. As a result, the refusal to create cloud sessions from a restricted session never appears on those releases.